**Q: I'm new to the small-business plugin, so maybe this is a silly question. If Gmail login fails while Claude is building my business pulse, wouldn't the most helpful thing be to stop and show me the error right there?**

The business-pulse skill in Anthropic's small-business plugin takes the opposite view. Its gotchas file describes Gmail auth as "intermittently flaky," and it warns that a raw auth error in the middle of the pulse, the skill's business briefing, looks broken and breaks the owner's trust in the skill. The file's bad example has Claude printing "Error: Gmail authentication failed. Please re-authenticate." and then either stopping the output or leaving the raw error in the Watch List section. The owner ends up seeing a broken tool rather than a useful briefing.